**Q: Anthropic sandboxes the bash tool on its servers, right? So I don't have to think about what commands my coding agent runs?**

That's a mix-up with the code execution tool, which does run server-side. The bash tool (`bash_20250124`) and the text editor tool (`text_editor_20250728`) on the Claude API are both client-executed. Your application carries out the calls, which means your application controls which files and commands are accessible.

When the agent operates on untrusted code, put two limits around these tools. One is a constrained working directory, which bounds where the agent works with files. The other is a command allowlist, a set of commands that you permit bash to run, such as your test and build commands.